# Troubleshooting the code execution tool on the Claude API

These entries cover Messages API requests that include the code execution tool, Claude's sandbox for Bash commands and file operations, on supported models such as `claude-opus-5-6`. They apply in any SDK language.

**A code execution call appears with no result.**
Check whether Claude also called a client tool, meaning a tool that your own application implements. When both are called together, the API returns the code execution call and holds back its result. Run your client tools and send their `tool_result` blocks. The code execution result then arrives in a later response.

**The application tries to answer a code execution call itself.**
Remove that handling. The API executes every command on the server, and normally passes the results to Claude within the same request. Your code never runs those commands and never builds `tool_result` blocks for them. That type of block is yours to send only for your client tools.

**A file created in the previous request can't be found.**
Requests get a new container by default. To continue in the earlier one, take the `id` from the earlier response's top-level `container` object and pass it back with the new request.

**Claude replied without running anything.**
This is expected for simple arithmetic, well-known math facts, simple unit conversions and translations, and for factual, conversational or creative prompts. A model such as `claude-opus-5-6` answers those directly even though the tool is present. If the request is borderline and you want a computed answer, add an explicit instruction such as "run code to verify this."

**A package download fails in the container.**
The sandbox has no internet connection, which limits Claude to the pre-installed libraries.